Marcus designs online courses for a nursing school. He has tried asking an AI to draft quiz questions and module outlines, but his approach changes from week to week, and he has no consistent method to share with the professors he supports.

The Claude Academy course AI Fluency for educators fits his job directly. It is made for faculty, instructional designers like Marcus, and education leaders. The course helps them apply the 4D AI Fluency framework, whose parts are delegation, description, discernment, and diligence, in three areas: course design, learning materials, and teaching practice. His outlines are course design and his quizzes are learning materials, so both fall within its scope. He can find it under "Start here" in the Claude for higher education collection, and the professors and his dean belong to its audience too.